**Q: Before changing a GrowthBook flag, how do I see what else it affects? Using the GrowthBook Skills plugin.**

Use the plugin's dependency graph skill. The Claude marketplace listing for GrowthBook Skills says this skill traces three things for a flag: its prerequisites, its reverse dependencies and its linked experiments. The stated purpose is to assess blast radius, meaning how far the effects of a change reach, before you make the change. To visualize flag dependencies, run:

```
/growthbook:flag-graph
```

Dependency auditing is one of the areas the plugin covers through its direct connection to the GrowthBook REST API.